To keep growth in context use visible at low fill, a chart can scale its bars against the fullest turn on display instead of against the whole window. The consequence is that a tall bar means "highest among the turns shown", and the absolute measure has to be read from the percentage beside it. Token Weather, the Claude Code mod in anthropics/claude-code-playground that draws a context forecast above the prompt, takes this approach for its block-character chart.